Receiving one particular participant's video at 720P takes three calls in the meeting-bots guide of the partner-built Zoom plugin (anthropics/knowledge-work-plugins). The resolution is chosen before the subscription, through `setRawDataResolution(ZoomSDKResolution_720P)`. The subscription then names the participant by `userId` and supplies the delegate object that will get the frames. Both calls are made on a helper that the bot obtains first from `GetRawdataRendererHelper()`.

```cpp
// Subscribe to specific user's video
auto* pVideoHelper = GetRawdataRendererHelper();
pVideoHelper->setRawDataResolution(ZoomSDKResolution_720P);
pVideoHelper->subscribe(userId, RAW_DATA_TYPE_VIDEO, new VideoRawDataDelegate());
```